**`max_tokens` covers more than visible text**

`max_tokens` is the limit that the Claude API enforces on the tokens of one response. With thinking turned on, three kinds of output count against it: the model's thinking, its tool calls, and the text of the reply. A value sized only for the expected answer can therefore be too small. When the cap is low, the request can end before any answer has been written.